# Troubleshooting contract reviews in Claude

## Symptom: Claude lists its edits but doesn't mark up the contract

You asked Claude to review an agreement and received a summary of recommended changes. The contract file itself has no markup.

**What you should be able to get:** a redlined contract, meaning a version with tracked changes and a margin comment on each edit. Together they show what to change and why the change matters, much like markup from a legal team.

**Fix:** Name the deliverable explicitly. Ask for "a redlined Word document with tracked changes and margin comments."

**How it works:** Claude can write a script that programmatically inserts tracked changes and comments into the file. The result is an editable document. In it you can read the exact language changes, accept or reject each suggested edit, and share the markup with your team.

## Symptom: The negotiation advice is generic

Claude's recommendations read as if they could apply to any company buying from any vendor.

**Cause:** The prompt said little about your circumstances. Claude's advice becomes more relevant as you supply more specific detail.

**Fix:** For a contract negotiation, explain three things:

- what makes you valuable to the vendor
- whether the deal is urgent
- what other options you have

A follow-up message might read: "We would be one of this vendor's larger accounts in our sector. Our current tool runs for another four months, so we are in no hurry, and we have a quote from a competing provider." With details like these, Claude can fit its recommendations to your situation.